The `claude.ai Claude Docs` connector can be switched off on its own in Claude Code. Before doing that, check whether you use the Sheets artifact template, one of the templates on a claude.ai account that also work from Claude Code. Claude writes the content of both Docs and Sheets through this connector, so Sheets users should leave it on.